`prompts/03-stress-test.md` is the prompt titled "Stress-test the rules" in Anthropic's Claude Code Migration Kit, published in the GitHub repository anthropics/code-migration-kit-with-claude-code. The kit holds prompts, templates and scripts for large-scale language migrations with Claude Code. This prompt belongs to Step 2 of a migration. It is run once the rulebook, the inventory and the dependency map have been signed off, and its prerequisites are a committed RULEBOOK.md and a committed inventory.